Background agents are the Claude Code feature for monitoring parallel sessions from a single screen. They are an alternative to keeping an eye on separate terminals, the arrangement you get by running `claude --worktree` with a different name in each terminal to start isolated sessions on separate git checkouts.